Three replacement keys later, a developer at a craft brewery group still gets `403` from the script that configures Claude for the company's Slack. He is about to ask for a fourth.

He should first read `error.details.error_code`. In the Claude Tag API, a beta limited to Claude Enterprise organizations, three `403` codes describe the organization and not the key:

- `claude_tag_writes_not_enabled`: the organization can only read through this API.
- `compliance_configuration_restricted`: the organization's compliance configuration does not let Claude Tag store anything new.
- `remote_sessions_not_enabled`: the organization isn't enabled to run Claude's sessions in the cloud.

All three share a remedy, which is to ask the Anthropic account team what the organization can change. Key problems carry other codes, `organization_level_scoped_api_key_required` and `api_key_scope_missing`, and those are the ones that a different key fixes.